**Claude Cowork: an introduction**

Claude Cowork is Anthropic's product for handing Claude a task that can be steered from anywhere. The user supplies a goal, and Claude carries out the work directly in the folders and tools that the user has chosen. What comes back is finished work for review. Because Claude operates on the files themselves, nothing has to be copied out of a chat or pasted into a document.

Anthropic sums up the way to instruct Cowork in a short phrase: "Say what, not how." A request states what is needed and leaves the method to Claude. For web tasks Claude opens browsers, and it takes over the user's screen only when it has to.

Delegating the method does not hide it. While a Cowork task runs, Claude displays each step, including the files it opens, the tools it uses and the choices it makes. A user can follow that progress from anywhere and redirect Claude if needed.

Cowork runs on web, desktop and mobile, and it is the same Claude on all three. Someone can begin a task at a desk and pick it up later on a phone.

The product's place in Anthropic's lineup has changed. Claude Cowork is now part of Claude, so a user simply asks for what they need, and Claude brings in Cowork's capabilities automatically when the task calls for working with the user's files. The change is not universal, since some organizations still have Claude Cowork separately.